From 30 minutes to two minutes: that was the drop in the time needed to write a board meeting summary, as reported by Partner Jackie Vullinghs. Two other investment team tasks shrank to minutes as well, namely an hour a day of pre-meeting research and market and competitor research that would otherwise have run two days. These results are the venture firm Airtree's own account of what it saw after adopting Claude Cowork.